A recipe app lets its editors upload folders of formatting instructions for Claude. The upload code dates from the beta period and still adds an extra header to every call, and the developer wants to move to the released interface.

Those folders are Agent Skills, and the Skills API is out of beta and needs no beta header. Migration begins with dropping `anthropic-beta: skills-2025-10-02` from requests. With an SDK, the code calls the non-beta namespace in place of the beta one:

| Language | Before | After |
| --- | --- | --- |
| Python, TypeScript, Ruby | `client.beta.skills` | `client.skills` |
| C#, Go | `client.Beta.Skills` | `client.Skills` |
| Java, Rust | `client.beta().skills()` | `client.skills()` |
| PHP | `$client->beta->skills` | `$client->skills` |

The move is optional: requests that still send the header keep working and keep returning the beta response shapes.